**Worked example: configuring Claude Data beta features on an Enterprise plan**

An Owner of a Claude Enterprise organization wants analysts to build dashboards that the sales team can read. The Data artifact template does this from a data warehouse or connected apps, with each chart showing its query and when it was last refreshed.

**Step 1: find the settings.** She opens Organization settings > Artifacts and sees nothing about Certified queries or Live sharing. Those two beta settings sit under Data in Templates and are hidden while Data is off. Data turns on by default on Enterprise plans on November 20, 2026, but she turns it on early, and both settings appear. They are off, which is the Enterprise default. A Team plan would have both on by default.

**Step 2: Certified queries.** This setting decides whether users can certify queries so that Claude reuses them across the organization. When she turns it on, she picks the marketplace and plugin that will store the certified queries. She writes down the plugin she chose, because clearing that choice makes existing certifications go away, and they return only when the same plugin is selected again.

**Step 3: Live sharing.** The sales staff don't have the connector that the analysts use. With Live sharing on, a dashboard can show them results from the connection of the editor who shared it, as long as they are in the organization. With it off, each person who opens the dashboard is asked to connect the data source themselves. She turns it on.